A support manager at an online retailer maintains a returns procedure with many steps and exceptions, and she doubts software can follow it without slipping. Ashwin Sreenivas, CTO and co-founder of the customer support platform Decagon, addressed this kind of work when explaining what his company values in Claude.

In Anthropic's Decagon case study, Sreenivas said Claude is "uniquely skilled at understanding and following intricate, multi-step processes with high accuracy." He also said, "It can navigate the nuanced business logic of each company's support processes, while catching potential errors before they happen." Business logic here means the particular rules by which a company handles its cases. The manager should read these statements as Sreenivas's assessment, drawn from Decagon's use of Claude in its AI support agents.